The "Starting Position Snapshot" is the exercise in the first lesson of the Claude Academy course "AI Fluency for Creative Work." It has learners capture, in a few honest notes, where they stand on AI in their creative work before they go through the course. The snapshot is used again later: learners return to it in the final lesson to see what changed.